**`response.Content` after an MCP connector call (Go)**

`response.Content`, returned by `client.Beta.Messages.New` when the Claude API's beta MCP connector is in use, can be walked with a type switch on `block.AsAny()`. A `BetaMCPToolUseBlock` is a call and exposes `ServerName`, `Name` and `Input`. A `BetaMCPToolResultBlock` is the outcome, with `IsError` and raw content available through `b.JSON.Content.Raw()`.

```go
for _, block := range response.Content {
    switch b := block.AsAny().(type) {
    case anthropic.BetaMCPToolUseBlock:
        fmt.Println("call:", b.ServerName, b.Name, b.Input)
    case anthropic.BetaMCPToolResultBlock:
        fmt.Println("result:", b.IsError, b.JSON.Content.Raw())
    }
}
```